**`comments_status` came back as `unavailable` on the Compliance API security posture endpoint. Temporary glitch?**

It may be, but you can't count on that. On `GET /v1/compliance/organizations/{organization_id}/security_posture`, the `comments_status` field reports whether the comments saved with attestations were read. The value `unavailable` means that they could not be read for this particular response, and each attestation's `comment` is null as a result.

A later request may succeed, so trying again is reasonable. Some causes persist, however. One example is an organization whose customer-managed encryption key cannot be used. If `unavailable` keeps coming back, consider a lasting cause of that kind.